**Most of Anthropic's Python SDK is generated from the OpenAPI spec. How do the hand-written helpers avoid drifting when the spec changes?**

They lean on the generated types instead of copying them. The CLAUDE.md guide in anthropics/anthropic-sdk-python prefers generated types to hand-written copies and gives two practices. First, lists are derived from generated types and pinned with a tripwire test, as `test_binary_media_types_track_generated_api_types` does. Second, a helper returns the concrete generated param type, as in `to_dict() -> BetaToolParam`, so that a spec change becomes a type error.

The guide also asks hand-written code to follow the generated models on discriminated unions: they are marked with `UnionDiscriminator`.